"What should I have ready before I describe our reporting routines?" asks a securities paralegal who is helping a listed company's general counsel prepare for a setup interview.

In the corporate-legal plugin from Anthropic's claude-for-legal repository, the cold-start-interview skill has a Public Company module that covers four governance topics when it is active. The first is the disclosure committee: whether a formal one exists, who sits on it (the CFO, CAO, IR, Legal or others), and whether it meets quarterly pre-earnings or as needed. The second is §16 reporting, which includes Form 4 filings. The third is the insider trading policy. The fourth is the earnings call: whether legal reviews scripts, prepares Q&A, does something else or has no direct role, and how far ahead of the call legal gets involved.

Notes on those four areas prepare the paralegal's team. The answers go to `## Public Company` in the config.